The editor of a newsletter tool closed her browser while an approval prompt was on screen. The Java backend later rejoined the Claude Managed Agents session, treated all history as handled, and the draft never advanced.

A tool call whose evaluated permission is `ask` has paused for the client's decision (under `always_ask`, or `auto` with no determination). Reconnecting leaves that duty in place: the client answers paused calls as in a normal streaming loop, and also any `ask` in the listed history that has neither a confirmation nor a result. The answer is a confirmation event, where `toolUseId` holds the paused call's id:

```java
client.beta().sessions().events().send(session.id(), EventSendParams.builder()
    .addEvent(BetaManagedAgentsUserToolConfirmationEventParams.builder()
        .toolUseId(toolUseId)
        .result(BetaManagedAgentsUserToolConfirmationEventParams.Result.ALLOW)
        .build())
    .build());
```

`Result.DENY` refuses the call. The decision comes from a person or the application's own rule, and an unattended client should deny.